**Which span attribute gives me `web_search_requests` for a Claude Messages call?**

None does. The OpenTelemetry spans for a Messages request, such as `anthropic.messages.create`, leave out the response's server tool usage counts, and `web_search_requests` is one of those counts. The Claude API represents that activity differently: each use of a server tool gets its own tool span. These tool spans are children of the API's `anthropic.messages.create` span, and a tool span's name is a fixed name, a space, and the tool name. To see how often a server tool ran in a request, count the API's tool spans for that tool.